**Keeping runners available when they exit on their own**

Runner processes in a Claude Code self-hosted environment can stop by themselves: when no session is left, after losing contact with Anthropic, or after their secret is revoked. A production deployment therefore needs automatic restarts on exit. It also needs growing pauses between attempts for the case where a runner repeatedly quits immediately after launch. Both behaviors come from deploying the runner under an orchestrator. Self-hosted environments are currently in public beta for organizations on Team and Enterprise plans.